**The `student_materials` document for math**

`id: "student_materials"` identifies the student page in Anthropic's `k12-lesson-plan-creation` skill. For math it starts from a skeleton meant to be adapted: a warm-up with the anchor task, a practice section pairing each problem with an `answer_box`, a `page_break`, and the exit ticket.

```
"<warm-up heading, kid-facing>"  group[ from_shared:anchor_task, answer_box ]
"<exit heading, kid-facing>"     group[ from_shared:exit_ticket, answer_box ]
```

A bare `answer_box` sizes to the grade band, and `ruled: true` is for answers that are composed sentences. Only the one problem whose hard part is the writing move carries a sentence support.